A wiki page of manual steps is how a wine-cellar inventory app currently rebuilds its assistant: define the agent, set up its environment, store credentials, add a skill, schedule a weekly stock check. The developer wants that setup in version control.

The Anthropic Terraform provider covers the long-lived parts of Claude Managed Agents, which are created once and last across sessions:

- Agents: `anthropic_beta_agent`
- Environments: `anthropic_beta_environment`
- Vaults and credentials: `anthropic_beta_vault`, `anthropic_beta_vault_credential`
- Skills: `anthropic_skill`
- Memory: `anthropic_beta_memory_store`, `anthropic_beta_memory`
- Scheduled deployments: `anthropic_beta_deployment`

The `beta_` types call beta APIs. All of these resources are created in the workspace that the provider acts in. On the Claude API the credential normally determines that workspace, and the optional `workspace_id` checks it:

```hcl
provider "anthropic" {
  organization_id = "00000000-0000-0000-0000-000000000000"
  workspace_id    = "wrkspc_00000000000000000000000"
}
```